On a recruiting team's internal interview tool, the Zoom connection renews correctly once and then breaks on the second renewal. Dmitri, who maintains the tool, finds that his code saves the new short-lived credential but keeps the original long-lived one in the database.

Refresh token rotation explains the failure. A refresh token is the credential that obtains new access tokens without the user re-authorizing. According to the oauth skill of the partner-built Zoom plugin in Anthropic's knowledge-work-plugins repository, Zoom rotates these: each refresh returns a new refresh token, and the old one becomes invalid. Dmitri's second attempt sent a token that had already been replaced. The skill's example updates both tokens after a refresh:

```javascript
await updateUserTokens(userId, {
  access_token: new_access_token,
  refresh_token: new_refresh_token, // NEW refresh token
  token_expiry: now + (expires_in * 1000)
});
```

The skill says always to save the new refresh token and never to reuse the old one.